# Claude in biology and chemistry research

Anthropic's Claude Team plan for scientists includes Claude Science, a workbench for rigorous scientific research that runs analyses, searches databases, and keeps a trace of the steps from data wrangling to publication. Among the uses that Anthropic lists for the plan, two concern the life sciences and chemistry.

The first is end-to-end analysis of biological data. Anthropic names molecular datasets such as scRNA, WGS, ATAC and MS-Spec, and says that the analysis runs from raw feature counts to biologically resolved results.

The second is synthesis planning. Retrosynthesis means working backward from a target molecule to the materials needed to make it. The researcher supplies the target either as a drawn structure or as SMILES, a text notation for chemical structures. Each proposed route is reviewed for protecting-group strategy, selectivity and step order, and the process ends with a path that starts from in-stock materials.

Researchers quoted by Anthropic describe related work of their own. One, speaking about medicinal chemistry, said that Claude "pulls structure-activity trends out of dense SAR tables and can read chemistry from images into SMILES and reaction steps." (SAR stands for structure-activity relationship.) That group also built a medicinal chemistry agent with Claude, which it uses to flag liabilities and to surface which series are worth advancing. Another researcher reported that data harmonization projects and standards development efforts "that would have taken a decade to complete" were realized in months.